**A nightly batch job that tenants only see the results of**

Property-management software sorts maintenance requests overnight with Claude, using prompts that the vendor's engineers wrote. Landlords and tenants see the priority labels and have no way to send the model anything. Linking the Google Cloud project in Anthropic's Verification Portal, a developer reasons that only staff prompt the model, so the project must be internal.

The portal's question about what the account is used for looks at who uses the product. **Customer use** applies to a product or service used by people outside your business, even when end users can't prompt the model. Landlords and tenants are outsiders, so that is the answer here.

The question can appear for AWS accounts and Google Cloud projects. Choose carefully: some access levels require **Internal use**, and a later change needs Anthropic support.